**We pause after compaction at a token threshold and hold on to some recent turns. I assumed their thinking blocks were safe. Are they?**

No. On Claude models with preserved thinking, which check sent-back thinking blocks against the conversation that produced them (the prefix check), turns you keep by pausing after compaction at a token threshold lose their valid thinking. Their blocks fail the check just as they would after a summary your own code wrote.

Two other situations on the Claude API end the same way. One is turns Claude produced while your code was summarizing in the background. The other is turns that remain after a cut, where you removed earlier messages. In each case, strip the `thinking` and `redacted_thinking` blocks from those turns, or send `prefix_mismatch_behavior: "drop_block"` on every request that includes them.